**Q: Odd inconsistency in our Linked billing tests: one teammate never sees the organization picker, and another sees it with organizations that can't even be linked. Bug?**

Both results are expected in the Linked billing beta of Claude Platform OAuth. The approval page skips **Select an organization** when the person belongs to just one Claude Platform organization. An organization with only a Claude subscription isn't counted, so your first teammate could have one of those plus one Platform organization and still skip the screen.

Your second teammate probably belongs to several Claude Platform organizations. A person in that position can get the screen even if only one of the organizations is able to link, and in that case the list also includes the ones that can't.